Trimming three paragraphs from a Claude API prompt might reduce the wait, and it might also change the answers. Neither effect is known until the project's eval has scored the new prompt and a measurement has timed it beside the current setup, on the same tasks and within one run. Only when quality held and the wait fell can the trim be called a win. Until then, `/claude-api latency-optimize` describes it as a proposal, the same as every other latency change, including edits suggested by `prompt-audit`.